Kay Zhu, co-founder and CTO of Genspark, noted in Anthropic's Genspark customer story that search satisfaction in the field has hovered around 80% for a decade, no matter how much better the underlying systems get. The explanation is that users adapt: as a system handles more, they ask harder questions, and the satisfaction rate stays flat. Genspark, which began as an AI search product, was seeing the same pattern.